**Too-large enum: cause and two fixes**

A too-large enum is a likely cause of Claude API tool calls that carry values the enum doesn't include. (An enum is the set of permitted values for a tool parameter.) Missing strict mode is the other likely cause of this symptom. Two fixes are available: shrink the enum so that it holds fewer entries, or add `input_examples` to the tool definition with examples that show valid choices.